**Q: Why does `user.define_outcome` give me a 400? It worked on our self-hosted Claude Managed Agents 0.16.0 server.**

Outcomes were available there, but self-hosted releases after 0.16.0 don't offer them. Sending a `user.define_outcome` event now produces a `400` error. Change your client so that it describes the task in a `user.message` event instead.

If you have other deployments still on 0.16.0 or earlier, look for open outcomes before upgrading them. Allow those to finish on the old release, because an outcome that's still open at upgrade time never receives a verdict.